**The grammar of an `ant` command**

The Anthropic CLI, `ant`, exposes each Claude API resource as a shell subcommand, and all commands share one pattern:

```
ant <resource>[:<subresource>] <action> [flags]
```

The first word names what you are working on. A colon optionally narrows it to a subresource. The second word is the action, and flags supply the arguments. Four commands show the range:

```sh
ant models list
ant messages create --model claude-opus-5-6 --max-tokens 1024 --message '{role: user, content: "Hello"}'
ant beta:agents retrieve --agent-id agent_01...
ant beta:sessions:events list --session-id session_01...
```

The first is the shortest form, a resource and an action. The second sends a message to Claude from the shell, with flags for the model, the token limit and the user turn. The third fetches one agent by ID. The fourth lists the events of a single session, with `events` as a subresource of `sessions`.

Two of these commands start with `beta:`. That prefix is the home of the beta resources: agents, sessions, environments, deployments, vaults and memory stores. When a command uses it, `ant` attaches the correct `anthropic-beta` header on its own, so you don't add the header yourself. The `--beta <header>` flag is there for the case where you want to override the CLI's choice.

You don't have to memorize the resource names. Running `ant --help` prints the list of resources, and adding `--help` to the end of any subcommand prints the flags that it accepts, as in `ant messages create --help`.